**Q: If I ask skill-creator to update my `research-helper` skill, I expect it to keep that name rather than tack on a version number. True?**

True. When the request is to update an existing skill instead of creating a new one, the skill-creator skill (anthropics/claude-plugins-official) tells Claude to preserve the original name. Claude notes two things, the skill's directory name and the `name` field in its SKILL.md frontmatter, and uses both unchanged. The skill's own example matches your case: an installed skill called `research-helper` is output as `research-helper.skill`, not `research-helper-v2`. This guidance appears in the Claude.ai instructions, and the Cowork instructions tell Claude to follow it there too.